**Q: My SSH config tunnels through the AWS CLI, and Claude Desktop on macOS fails with `Unable to locate credentials`. What should I change?**

Edit the `aws` command inside your `ProxyCommand` and name a profile with `--profile`. That profile, defined in `~/.aws/config`, must meet two conditions:

* It sets a region.
* It gets credentials without any input from you, for example with `credential_process`.

The same fix covers the AWS CLI error `You must specify a region`, and it applies to Claude Desktop on Linux as well as macOS. These errors occur because, when your shell exports `AWS_SESSION_TOKEN`, `AWS_SECURITY_TOKEN`, or `AWS_CREDENTIAL_EXPIRATION`, the `ProxyCommand` doesn't receive the shell's AWS credentials, `AWS_REGION`, or `AWS_PROFILE`.